**Stuck on an older PHP SDK release for now. What are my options for turning on `auto` in Claude Managed Agents, and is C# in the same position?**

Both SDKs have a type for the `auto` permission policy (the server evaluates each tool call), starting from a specific version. PHP has it from 0.48.0:

```php
permissionPolicy: BetaManagedAgentsAutoPolicy::with()
```

C# has it from 12.48.0:

```csharp
PermissionPolicy = new BetaManagedAgentsAutoPolicy()
```

If your installed release is earlier than that, you have two routes: upgrade the SDK, or build the request with cURL or `ant`. In the request's JSON, the setting is `"permission_policy": {"type": "auto"}`.